Three minutes after halting a thumbnail-resizing agent, a developer at a stock-photo site sees the status `paused` and is about to tell her team that everything has stopped. She should look at her containers first.

On a self-hosted Claude Managed Agents server, `paused` describes only what the server has recorded about that agent's own sessions. A sandbox, the container or pod where a session's work runs, can keep going in three cases. Its worker may have lost contact with the server. Its work item may have been force-stopped, and code inside the sandbox is able to do that. Or its session may be terminated, archived or deleted.

She lists the containers or pods that still run and stops any leftover sandbox of that agent herself.